**Scope of the Not copied to your storage setting**

**Not copied to your storage**, found under **Safety Case and Transcript storage** in the Claude Console, stops two kinds of data from going to your customer-owned Amazon S3 bucket: Transcripts and Safety Cases. It is the alternative to taking the bucket off a workspace entirely in Enterprise Frontier Safeguards (EFS, beta). When the bucket continues to receive Sealed Safety Data after this change, the remaining retirement steps don't apply. Don't delete the storage destination, and don't remove Anthropic's access.